`docker compose up -d --force-recreate cma-server` recreates the server container in a Docker Compose install of self-hosted Claude Managed Agents, and it follows the mounting of a private certificate authority's certificate. Two conditions apply to the run. Use a terminal in which no `ANTHROPIC_`, `CMA_`, `SSL_CERT_`, or proxy variables are set. Also supply the same `COMPOSE_FILE` value or `-f` options that were used to start the stack.